Tightening an environment's networking does not restrict the web tools in Claude Managed Agents, and the Console's org-level web settings have no effect on them either. The restriction belongs on the `configs` entry for `web_search` or `web_fetch`, where `web_fetch` also takes `max_content_tokens` and `web_search` takes `user_location`. Once a domain is off limits, `web_search` omits its results and `web_fetch` answers with the error result `url_not_allowed`. Each tool keeps its own list of 1–64 plain hostnames, subdomains included, given as either `allowed_domains` or `blocked_domains` but not both.